**Decision guide: tool runner or a hand-written loop?**

Applications that give Claude tools need something to execute each tool call and return the result. On the Claude API you can use the SDK tool runner, a beta helper that automates this cycle, or you can write the loop yourself, which is called the manual loop. These questions settle the choice.

**Is the code in Rust?** Write the manual loop. Anthropic's Rust SDK ships without a tool runner. The runner is available in the Python, TypeScript, C#, Go, Java, PHP and Ruby SDKs.

**Should Claude keep working while a slow tool finishes?** That behavior comes from async tools, a Messages API feature, and the runner doesn't support it. Build your own loop. Workarounds inside the runner fail on two counts. A call to the feature's wait tool is met with the runner's error for unrecognized tools, for example `Error: Tool 'wait' not found`. And a tool function has no means of returning a result that marks the tool as still running.

**Do you need human-in-the-loop approval, custom logging or conditional execution?** Use the manual loop for these as well.

**Do you just want tools executed and an answer at the end?** The runner fits. In TypeScript, for instance, you create it with `client.beta.messages.toolRunner` and then await the runner object itself to obtain the final message:

```typescript
const finalMessage = await runner;
```